The owner of a bike-rental chain has an agent that checks fleet availability through an outside booking system. Her developer has created the agent, prepared an environment and stored the booking system's credential. What remains is starting a conversation that actually logs in.

With Claude Managed Agents (beta), that happens in one Python SDK call. The agent declares the booking system as an MCP (Model Context Protocol) server, the credential sits in a vault (a collection of credentials registered once and referenced by ID), and session creation ties them together:

```python
session = client.beta.sessions.create(
    agent=agent.id,
    environment_id=environment.id,
    vault_ids=[vault.id],
)
```

Here `agent`, `environment` and `vault` are the objects created earlier. `vault_ids` takes a list, even for a single vault. The vault needs a credential whose `mcp_server_url` points to the same server as the agent's declared `url`; otherwise the connection is tried without authentication.